**Q: What makes a good "no" to a refund, according to the ticket-deflector skill?**

The refund-denial example in the ticket-deflector skill of Anthropic's Small Business plugin names three things its draft reply does. First, it says no early and plainly; the sample draft gives a "Straight answer on the refund" right after one line of sympathy. Second, it states the reason once, here the 60-day returns window, without apologising for the policy twice. Third, it finishes on something the customer can actually do next. In the sample, the made-up customer is asked to send a short video of the noise her mixer makes so that a manufacturer warranty claim can be opened.